**"By value" and "by reference" keep coming up for Claude's mid-conversation tool changes. What do they mean for my header choice?**

They describe how a `tool_addition` block specifies the tool it adds. By reference, the block names a tool already declared in `tools[]`, using a `tool_reference`. By value, the block carries the tool's full definition.

The two beta headers differ on exactly this point:

| Beta header | By reference | By value |
|---|---|---|
| `mid-conversation-tool-changes-2026-07-01` | Yes | No |
| `inline-tools-2026-09-15` | Yes | Yes |

Platform narrows the choice. Bedrock Mantle and Vertex have only `mid-conversation-tool-changes-2026-07-01`, so additions there are by reference. Model support applies as well: Claude Opus 5.6 and Claude Sonnet 5.6 are among the supported models, and Claude Sonnet 5 is not.